A stack trace from a concert-listing scraper ends in `pydantic.ValidationError` and gives no hint why Claude's JSON stops mid-field. The scraper streams structured outputs (schema-constrained JSON) through a Python SDK stream helper with an output format.

One cause is `schema_enforcement_failed`, a stop reason that models later than Claude 5.5 can return when a response doesn't match the schema. If the JSON is cut short, `client.messages.parse()` and a stream helper with an output format both raise `pydantic.ValidationError` in Python, or `AnthropicError` in TypeScript. A tool runner with an output format can raise the same error. The error doesn't name the stop reason.

The developer has two options: catch the error, or call `client.messages.create()` and check `stop_reason` before parsing, accepting JSON only at `end_turn`. The SDK doesn't retry at this stop reason.